`transcripts` and `review` are two IAM roles with a limit in common: neither can read a Transcript. They are among the seven roles that give Anthropic access to an Amazon S3 bucket in Enterprise Frontier Safeguards (EFS, in beta) customer-owned storage. The `transcripts` role does handle Transcripts in other ways. It writes them under the `transcripts/` prefix, and it can list their versions and permanently delete those versions.